**How to move computer use to Claude Opus 5.6 on the Claude API**

Computer use on Claude Opus 5.6 is declared through a toolset named `computer_toolset_20260801`. Claude requests actions in `tool_use` blocks, and your agent loop carries them out and sends back results. These steps apply to code written for Claude Opus 5, earlier Opus models, or Claude Sonnet 5.

Older tool versions don't work. Declaring `computer_20251124`, `computer_20250124`, or any other earlier version produces a 400 error. The Claude API message begins with `'claude-opus-5-6' does not support tool types:` and then identifies the type it refused.

**1. Change the declaration.** A Python request for Claude Opus 5 looked like this:

```python
client.beta.messages.create(
    model="claude-opus-5",
    max_tokens=4096,
    betas=["computer-use-2025-11-24"],
    tools=[
        {
            "type": "computer_20251124",
            "name": "computer",
            "display_width_px": 1024,
            "display_height_px": 768,
        }
    ],
    messages=[{"role": "user", "content": "Open the display settings."}],
)
```

Remove the beta header, the `name`, and both display dimensions:

```python
client.messages.create(
    model="claude-opus-5-6",
    max_tokens=4096,
    tools=[{"type": "computer_toolset_20260801"}],
    messages=[{"role": "user", "content": "Open the display settings."}],
)
```

**2. Process the whole turn.** Claude Opus 5.6 can request several actions at once, so iterate over all the `tool_use` blocks.

**3. Dispatch on `name`.** Each block's `name` tells you the action. Stop reading `input.action`.

**4. Return `toolset_name`.** Copy this value from each block onto the result that answers it. The field is `toolsetName` in Java and PHP, and `ToolsetName` in C# and Go.

The migration from `computer_20251124` includes further changes beyond these four, so complete those as well.